# Why scvi-tools Needs Raw Counts

The scvi-tools skill in Anthropic's bio-research plugin (GitHub repository anthropics/knowledge-work-plugins) ships a troubleshooting guide, `references/troubleshooting.md`, for diagnosing and resolving common issues across all scvi-tools models. Several of its entries come back to one requirement: the models work on raw integer counts, not normalized values.

For the main expression matrix `adata.X` of an AnnData object, a violation appears as the error "X should contain integers" or "layer not found". The guide first inspects the matrix, then either recovers the data stored in `adata.raw` or points setup at a layer named `counts`.

```python
import numpy as np
print(f"X max: {adata.X.max()}")
print(f"Contains integers: {np.allclose(adata.X.data, adata.X.data.astype(int))}")

if hasattr(adata, 'raw') and adata.raw is not None:
    adata = adata.raw.to_adata()

scvi.model.SCVI.setup_anndata(adata, layer="counts")
```

The recovery step applies only when the data is normalized and `adata.raw` is not None.

Protein measurements from CITE-seq follow the same rule. The totalVI model requires raw integer counts for protein data, but Seurat's `NormalizeData(normalization.method = "CLR")` transforms the raw ADT (protein) counts. CLR-normalized protein values are not integers, can be negative, and lead to poor training results. The check looks at the protein matrix in `obsm`:

```python
protein = adata.obsm["protein_expression"]
print(f"Min value: {protein.min()}")  # Should be 0 if raw counts
print(f"Contains integers: {np.allclose(protein, protein.astype(int))}")
```

When the data comes from Seurat, the remedy lies on the R side: export the counts slot instead of the data slot, for example with `GetAssayData(seurat_obj, assay = "ADT", slot = "counts")`.